`zoom` is the member of the Claude API's browser use tool (`browser_toolset_20260801`) whose results never receive a `Tab Context` footer, the API-rendered summary of open tabs. This holds even when the result includes a `browser_state` block; download lines from that block are still rendered. The footer is also skipped on any result whose `tabs` list is empty when the call carried no `tab_id`, since no tab exists to name.